**Q: Month-end always eats my weekend, and I never know how to explain the numbers to my accountant. Does Claude for small business do anything for that?**

It has a close-the-books workflow for that job. Anthropic says Claude can check your books against Stripe and Shopify, flag anything that looks odd, and explain the month in plain English. That explanation is meant to be something you can share with your accountant. Like the other workflows in Claude for small business, it can be scheduled, and month-end is one of the timing options Anthropic names. Claude prepares the work while you make the calls and sign off, and it doesn't file anything for you.